**How should my CI pipeline authenticate when it runs Terraform against the Claude API?**

Use a Workload Identity Federation profile. With the official Anthropic Terraform provider (`anthropics/anthropic`, currently in beta), a federation profile is the recommended credential for pipelines, and you select it by setting the `ANTHROPIC_PROFILE` environment variable to the profile's name:

```bash
export ANTHROPIC_PROFILE=<profile>
terraform apply
```

An API key is only the fallback, for cases where neither a federation profile nor an `ant auth login` sign-in works. This advice covers the provider on the Claude API. On Claude Platform on AWS and on Claude Models on Google Cloud (Anthropic managed), the provider uses the cloud's credentials instead.